Missing socks, shrunken sweaters and skipped pickups make up most of the mail at a laundry delivery service. The Claude API router passed its launch tests in the spring. Since then the developer has only watched live traffic, which changes every week and so never shows whether the router itself treats like tickets alike.

The criterion that answers this is classification consistency, which assesses how consistently Claude classifies similar tickets over time. It is crucial for keeping routing reliable. To measure it, the developer assembles a set of standardized inputs, for example several typical lost-item, damage and scheduling messages, and tests the model with that set periodically. The suggested target for Claude ticket routing is a consistency rate of 95 percent or higher. A run that falls below the target is a signal to investigate.